**Auto mode and its two companion levers**

Auto mode is an example of an autonomous feature, and adding such features is one of three ways to maximize both performance and token efficiency in a coding product on Claude Sonnet 5. The other two are setting effort, the parameter that trades intelligence against token spend, to `xhigh` or `high`, and requiring fewer human interactions. Limiting interactions comes with a condition: the first human turn should specify the task, the intent and the relevant constraints.